A supervising attorney asks whether a state law could override the renewal clause in a subscription deal. The firm's research database turns up almost nothing, and he does not want the gap papered over with material from elsewhere.

The "No silent supplement" rule in the saas-msa-review skill addresses this case. The skill belongs to the commercial-legal plugin in Anthropic's claude-for-legal repository. If a query to the configured legal research tool (Westlaw, or a firm platform) returns few or no results for a statutory override that might bear on the deal, such as an auto-renewal statute, data-portability mandate or consumer-protection rule, Claude is told to report what was found and stop. It must not fill the gap from web search or model knowledge without asking. The skill leaves that choice to a person: "A lawyer decides whether to accept lower-confidence sources."